A research agent's harness, the code that runs its tool loop, adds "request independent reads together" after every batch of tool results. After an hour the history holds dozens of copies, and the developer has begun writing cleanup code to remove the old ones.

The Claude Messages API offers a turn-scoped system message for this case. It is a kind of mid-conversation system message, meaning a `role: "system"` entry placed inside `messages`. It renders for a single turn and costs nothing afterward. The model receives only the newest copy of the reminder, while every earlier copy can stay in the history untouched, so the cleanup code is unnecessary.

The harness sends a fresh turn-scoped reminder after each batch of results. Another nudge of the same sort is "the user hasn't heard from you in a while."